A team building a property management app on the Claude API uploads its lease-summary instructions through the Claude Console. Because the company's admin enabled **Plugin security scanning** months ago, the developers assume their uploads are being checked automatically and skip the manual review.

That assumption is wrong. The uploads are Agent Skills, and the automated content scanning available to Claude Enterprise organizations covers custom Skills in claude.ai and Claude Cowork. It doesn't cover the Claude API. Skills uploaded through the Skills API (`/v1/skills`) aren't scanned, and this includes uploads made from the Claude Console.

For API deployments, the team should rely on two things: version pinning and the manual review checklist. The checklist means reading the whole Skill directory, running scripts in a sandboxed environment, and checking for adversarial instructions, network calls, hardcoded credentials and data exfiltration patterns before deployment.